The Shippo connector for Claude, which brings Shippo's multi-carrier shipping software to Claude, provides four tools. Its Claude marketplace listing names them as follows:

- `shippo_list_tools`
- `shippo_describe_tool`
- `shippo_read_execute_tool`
- `shippo_write_execute_tool`

Every name begins with the prefix `shippo_`. Read and write are separate tools in this connector, so actions that change state can require approval.